**A route and split metadata are not quite enough**

Consider an MCP server on a Claude Enterprise MCP tunnel whose OAuth authorization server sits inside the company network, or blocks Anthropic by source IP. The authorization server has a route on the tunnel, and split metadata is in place. Sign-in can still fail if the MCP server doesn't list that route's hostname. With the hostname listed, continue to the standard steps for adding a custom connector; without it, fix the listing first. The place to look is `authorization_servers` in the MCP server's `/.well-known/oauth-protected-resource`.